At a car-rental chain, the developer downloads all Claude usage and discards most of it in code, keeping only requests that one particular key made in one particular workspace.

List filters in the Usage and Cost Analytics API (beta) do that narrowing on the server. Most dimensions that can be grouped have a matching filter, and a filter works even when nothing is grouped. Separate filters combine with AND, so this Python SDK request for a Claude Console organization counts only usage that matches both the workspace and the key:

```python
import anthropic

client = anthropic.Anthropic()

rows = client.beta.organization.analytics.usage.list(
    starting_at="2026-09-01T00:00:00Z",
    ending_at="2026-09-08T00:00:00Z",
    workspace_ids=["wrkspc_01JwQvzr7rXLA5AGx3HKfFUJ"],
    api_key_ids=["apikey_01Rj2N8SVvo6BePZj99NhmiT"],
)

for row in rows:
    print(row.usage.total_tokens)
```

Values inside one filter combine with OR. A second ID in `workspace_ids` would accept either workspace, and each filter holds up to 100 values.